**Q: Does `/claude-api build-eval` define "good output" for my Claude app on its own, or do I get a say?**

You get a say. What "good" means is one of the decisions that the workflow puts to you through `AskUserQuestion`, the tool it uses to present multiple-choice questions. Others include which type of grader to use, where the inputs come from, and which guardrails matter. Each question comes with concrete options, and the assistant's suggestion is listed first with the label "(Recommended)", so you can accept it or choose differently. In headless runs where `AskUserQuestion` isn't available, the workflow asks one short question at a time. Separately from these choices, the final inputs and grading method each need your explicit written approval.